**Q: Can I see what a turn cost and whether it succeeded when I call my hosted Claude Agent SDK agent over HTTP?**

Yes, read the result message, the last `event: message` before `event: done`. On the server hosting the Python Claude Agent SDK research agent in the Claude Cookbook's "Hosting your agent" notebook, that message includes `subtype`, `duration_ms`, `duration_api_ms`, `is_error`, `num_turns`, `session_id`, `stop_reason`, `total_cost_usd` and `usage`. One run on `claude-sonnet-4-6` produced this (truncated):

```text
data: {"subtype": "success", "duration_ms": 20980, "duration_api_ms": 20812, "is_error": false, "num_turns": 3, "session_id": "77597263-a169-4236-b3d4-8ec14f90fd2b", "stop_reason": "end_turn", "total_cost_usd": 0.0502906, "usage": {...
```

Look at `subtype` and `is_error` for the outcome and at `total_cost_usd` for the cost. The values `"success"` and `"end_turn"` are examples from that run.